# Decision guide: should self-hosted Claude Managed Agents sandboxes run under `runc`?

Sandboxes are the Kubernetes pods where agents' commands run in self-hosted Claude Managed Agents. Work through these questions in order before you choose `runc`, the standard container runtime, for them.

**1. Can your nodes run gVisor or Kata?**
If they can run either one, use it. These sandboxed runtimes keep agents' commands apart from the node's kernel, and Anthropic recommends them. `runc` is the option for nodes where neither is possible, and it runs sandboxes as ordinary containers.

**2. Where does the cluster run?**
A `runc` setup needs a cluster outside Google Kubernetes Engine (GKE). The cluster is excused only from having a sandboxed runtime. It must still satisfy the rest of the requirements that apply to clusters other than GKE.

**3. What does `platform` say in your sandbox values file?**
Open `cma-values.yaml`, the values file for the sandbox Helm chart. Three values of `platform` work with `runc`: `eks`, `aks` and `generic`.

**4. Can you give sandboxes their own nodes?**
Nothing else may run on them. Each one receives the label `cma.anthropic.com/sandbox-node=true` and the taint `cma.anthropic.com/sandbox-node=true:NoSchedule`, and the taint keeps other pods away.

**5. Do you accept a shared kernel?**
With `runc`, agent commands and the node use the same kernel. A kernel flaw can hand an agent the node and all the pods on it.

| Situation | Choice |
|---|---|
| Nodes run gVisor or Kata | Use that runtime |
| Cluster is on GKE | `runc` setup isn't available |
| No nodes to reserve for sandboxes | A `runc` requirement is unmet |
| Neither runtime works, non-GKE cluster, dedicated nodes, valid `platform` | `runc` is possible |